**Q: As a longtime Flask developer, I find header dispatch clumsier than paths. What tipped the decision for MCP anyway?**

Two reasons decided it in SEP-2243, the MCP proposal created 2026-02-04 for the Streamable HTTP transport. The first was backwards compatibility. Path-based routing would have forced all existing MCP servers to take a major update and potentially to support two sets of endpoints for multiple versions, whereas header-based routing needs minimal client-side changes.

The second was infrastructure. The primary goal was to let load balancers, proxies and web application firewalls (WAFs) route and process requests without parsing the body. That benefit applies whatever the server framework, and it was judged to outweigh the extra complexity in frameworks like Flask. SEP-2243 is Final and historical, and the current MCP specification is authoritative.